**A dedicated Entra app for the local Microsoft 365 connector**

The local Microsoft 365 connector in Claude Desktop on 3P requires its own public client app in Microsoft Entra, dedicated to local mode. Do not reuse the desktop client app registered for the remote connector. That app has consent only for the connector's own scope, so its tokens reach nothing but the connector service. The local-mode app needs Microsoft Graph permissions directly, and adding them to the remote connector app's client ID would let every token issued for that ID read Microsoft 365 data directly across the tenant.